**Q: New to this. Why does claude-quickstarts' openshell-policy run the OpenShell gateway in a container instead of directly on my Mac?**

Because of how OpenShell 0.1.2's docker driver lays out a sandbox, as found when openshell-policy was run on Docker Desktop on Apple silicon. Each sandbox has two containers. The workload runs non-root with no capabilities and `network_mode=none`. A separate supervisor runs as `nobody` on a read-only root with host networking, and it dials the gateway on the Docker host's loopback. On Docker Desktop that loopback belongs to the Linux VM, which the Mac cannot reach. The reference therefore uses a containerized gateway and an ops container, found in `stack/openshell/` and `scripts/ops`.